**Chained verification loops in Claude Code**

A verification loop is a repeating cycle in which an AI agent checks its own work and fixes what fails before moving on. Claude Code lets such loops be packaged as skills, which are reusable written procedures. In the *chained* arrangement, a skill ends by calling another skill. Several verified handoffs then run from start to finish, and the chain can carry the whole development cycle on its own. The developer's involvement is limited to the moments when something escalates back.

Delba de Oliveira, a member of the Claude Code team, reported in an article dated July 22, 2026 that members of that Anthropic team used the pattern in their day-to-day work. Their chain had four parts. `/code-review` hunts for bugs, and `/simplify` cleans up the diff. A `/verify` skill confirms end-to-end behavior. If the change touched UI, a custom `/design` skill checks it against guidelines kept in a DESIGN.md file.

De Oliveira describes the effect of chaining as a move from habit to contract. The habit is "I always run /verify after /simplify", which depends on a person remembering. The contract is "/simplify always runs /verify when it finishes", which is written into the skills.

Two cautions accompany the pattern. The first concerns flexibility, which chaining trades for automation: when the steps are independent enough that a developer sometimes wants to run one alone, chaining can be skipped. The second concerns cost. Chained verification loops can increase token spend, so de Oliveira recommends testing them before any broad deployment.